The Schwab Advisor Services connector listing in the Claude marketplace includes a disclosure about Schwab's relationship to outside providers. It says that third-party providers and AI tools are independent from Schwab, and that Schwab does not operate, supervise, endorse or recommend them. For additional disclosures, terms and information, the listing directs readers to SchwabAdvisorCenter.com.